A legal-drafting product attributes Claude usage to services by API key. One group in the report has no key at all, and the developer suspects a bug. Meanwhile, the prompt designers have spent the week trying drafts in the browser.

Their experiments explain the entry. API usage from playground in the Claude Console is not associated with an API key, and neither was usage from the legacy Anthropic Workbench that preceded it. The legacy Usage and Cost API, supported for Claude Console organizations, therefore reports `api_key_id` as `null` for this usage. The value remains `null` even when the request to `/v1/organizations/usage_report/messages` groups results by that dimension.

The attribution code needs to accept a `null` key instead of failing or dropping the entry, because those tokens are still part of the organization's API usage.